Rosa runs technology for a community college's evening courses. The Zoom window inside the course site appears as expected, but neither the lecturer nor the students can get into the class.

This symptom has its own branch in the fast decision tree of the Meeting SDK Web Client View preflight runbook, which ships with the Zoom plugin in Anthropic's knowledge-work-plugins repository: "UI loads but cannot join -> wrong role/ZAK/password field or invalid meeting data."

So Rosa's developer reviews what is sent with the join or start attempt. He checks that each person has the right role, that the ZAK is correct for the lecturer's host start flow where one is needed, and that the password field is right. He also confirms the meeting data itself is valid, including the `meetingNumber`, which the runbook lists among the required meeting identifiers.